**Our team uses Claude through Microsoft Foundry, and I'd like to check a file's size and name from the terminal. How do I authenticate that request?**

Use an `api-key` header. On Microsoft Foundry, the Get File Metadata call carries your Foundry key in `api-key`, whereas the `api.anthropic.com` version uses `Authorization: Bearer`. The hostname starts with your Foundry resource name, and `/anthropic` comes before the usual `/v1/files/{file_id}` path:

```bash
curl https://$ANTHROPIC_FOUNDRY_RESOURCE.services.ai.azure.com/anthropic/v1/files/$FILE_ID \
    -H 'anthropic-version: 2026-10-21' \
    -H "api-key: $ANTHROPIC_FOUNDRY_API_KEY"
```

Set `ANTHROPIC_FOUNDRY_RESOURCE`, `ANTHROPIC_FOUNDRY_API_KEY` and `FILE_ID` before running it. The endpoint returns a `FileMetadata` object, and the name and size you want are in its `filename` and `size_bytes` fields.